A customer checking the cart, following an order's status, or reviewing a plan of items for a trip can see each one as an interface element drawn right in the chat. Product displays and comparisons appear the same way. Rendering these as UI components inside the conversation is a capability of the shopping agent from Claude for commerce, the open-source blueprint for building commerce agents on Claude.